Does a user have to paste a link before Claude (for example `claude-opus-5-6`) will read a page through the Messages API? Not always. A URL typed by the user is enough, and so is a URL that an earlier tool call returned. When there is no address at all and the user just names an article or a README, Claude needs web search enabled to find it first. The retrieval itself, in each of these cases, is done by the web fetch tool, `web_fetch`.